A release engineer wants the nightly pipeline to run a deep bug review and save the results to a file, with nobody at a keyboard.

The `claude ultrareview` subcommand of Claude Code is built for CI jobs and scripts. It launches the same cloud review as the interactive `/code-review ultra` (ultrareview, a research preview), blocks until the remote review finishes, and prints the findings to stdout. Progress messages go to stderr, which keeps stdout parseable:

```bash
claude ultrareview --trust-workspace > findings.txt
```

The `--trust-workspace` flag (v2.1.309 or later) is there because Claude Code can't ask about folder trust when output goes to a file; she should add it only for code she trusts. The subcommand needs the same setup as the interactive command: claude.ai account authentication, and usage credits turned on for paid reviews.